**Purpose of the May 2024 Consumer Terms of Service revision**

The Consumer Terms of Service update that Anthropic made effective on May 1, 2024 dealt, at a high level, with subscriptions bought through an app. It clarified two things for those subscribers: how they can pay for the subscription and how they can manage it. The clarification applied to subscriptions to Anthropic's consumer services, with Claude Pro given as the example.